A tester named Wei is handed a finished company-login feature and told to confirm that it is done. The spec says only that sign-in should work, which leaves him nothing definite to check.

Acceptance criteria fill that gap. The write-spec skill in Anthropic's product-management plugin tells Claude to write them either as a checklist or in Given/When/Then format: Given a precondition or context, When the user takes an action, Then an expected outcome follows. Its example concerns SSO login:

- Given the admin has configured SSO for their organization
- When a team member visits the login page
- Then they are automatically redirected to the organization's SSO provider

The checklist form lists items to tick off:

```
- [ ] SSO login links to existing account if email matches
- [ ] Failed SSO attempts show a clear error message
```